**OK, `keep-names.sh` passed on the rerun and I've copied the files across. Can I start the new self-hosted Claude Managed Agents stack now?**

Two things remain in this Docker Compose upgrade. First, the copies replaced files in the new Compose directory: `.env`, which now has your database and volume names, and `compose.config.yaml` if you copied that too. Any edits you had made for the new release in those files need to be made again.

Second, mind where you resume. Continue with the "Start the new release" step of the upgrade from the old Compose directory. The old stack is up at this point because the script needed its containers, and that step stops the old stack first.